Priya builds small AI agents as a hobby, and she wants one of them to do things on her Mac desktop instead of only answering in a chat window. She is looking for a piece of software that sits between the agent and the operating system and does not bring a heavy stack with it.

MacOS-MCP, listed in the Claude marketplace, is meant for that role. The listing calls it a "Lightweight MCP Server for macOS desktop interaction." It is an open-source MCP server, meaning a server program that offers tools to an AI agent, and its purpose is to bridge AI agents with the macOS operating system. Priya can find it on its marketplace page, which has an "Add to Claude" button. Since the project is open source, she can also read how the bridge is built.